To find out what kind of event is about to be previewed, and under which identifier, a Claude Managed Agents (beta) client with event deltas enabled looks inside a nested `event` object. There `type` might read `agent.message` and `id` might read `sevt_01abc...`. Each `event_id` is announced this way at most once per connection. The announcement is recognized by its top-level `type`, which is `event_start`:

```json
{"type": "event_start", "event": {"type": "agent.message", "id": "sevt_01abc..."}}
```